The helper agent behind a software-comparison site for school IT staff is wired up correctly, yet the main agent's instructions say only "research thoroughly." Nothing tells it whom to hand work to, in what size, or what to do with forty products instead of four.

In a Claude Managed Agents multiagent session (beta), the lead receives delegation tools automatically and decides when to use them, so its `system` prompt should set the policy. Name the worker, ask for one self-contained task per spawn with several in parallel, and say when to start a workflow run, the mechanism suited to work with many pieces. In the Python SDK, with `worker` being the agent named "Web researcher":

```python
lead = client.beta.agents.create(
    name="Research lead",
    model="claude-opus-5-6",
    system="Plan the work. Delegate each independent, reading-heavy question to Web researcher, one self-contained task per spawn, several in parallel. When there are more questions than a few spawns can cover, start a workflow run that gives each to Web researcher.",
    multiagent={"type": "multiagent_20261001",
                "subagents": {"type": "enabled", "predefined_agents": [worker.id, {"type": "self"}],
                              "inline_agents": {"type": "disabled"}},
                "workflows": {"type": "enabled", "predefined_agents": [worker.id],
                              "inline_agents": {"type": "disabled"}}},
)
```

Each spawned task starts with a fresh context window, which is why the tasks need to be self-contained.